Establishing success criteria is a step to complete before building legal summarization with Claude. It means choosing the standards by which the quality of Claude's summaries will be judged. The step is needed because summary evaluation is notoriously challenging: compared with many other natural language processing tasks, it often has no clear-cut, objective metrics, and it can be highly subjective, since readers differ in which aspects they value.